**Q: A colleague told me that Zoom's SCIM API doesn't split permissions per action the way other Zoom APIs do, and that one scope covers users and groups alike. Is that right?**

A: Your colleague is right, according to the granular OAuth scopes reference in the partner-built Zoom plugin for Claude (anthropics/knowledge-work-plugins), which pairs each Zoom API endpoint with its scopes. Every SCIM endpoint listed there uses the single scope `scim2:admin`. On the Group side, that covers creating, listing, getting, updating and deleting a group. On the User side, it covers creating, listing, getting, updating, deactivating and deleting a user. Reads and writes share that one scope, so listing users is paired with `scim2:admin` just as deleting a user is.